Committing a settings file to a repository can't put a Claude Code cloud session into bypass-permissions mode. The session begins in whichever permission mode the mode dropdown displays, and no notice tells you that a setting was skipped. Two values of `defaultMode` get this treatment in cloud sessions when they come from settings files: `"bypassPermissions"` and `"dontAsk"`.